**First week with Claude Platform. How do I get at capabilities that aren't in the regular API yet?**

Send a beta header. It's how you opt in to experimental features and new model capabilities before they become part of the standard API. For example, `compact-2026-09-04` is the header required for compaction and preserved thinking, a beta feature on select models that lets thinking in turns kept after an API-written summary stay valid. In the Python SDK, beta headers go in the `betas` list, and one request can carry more than one:

```python
import anthropic

client = anthropic.Anthropic()
response = client.beta.messages.create(
    model="claude-fable-5-1",
    max_tokens=8192,
    betas=["compact-2026-09-04", "thinking-binding-controls-2026-08-01"],
    messages=[{"role": "user", "content": "Outline a release plan."}],
)
```

The second header is the one that the `prefix_mismatch_behavior` setting needs.